An inventory script on Claude Models on Google Cloud (Anthropic managed) enumerates skills with `GET /v1/skills`, files with `GET /v1/files`, message batches with `GET /v1/messages/batches`, and models with `GET /v1/models`. Any predefined IAM role will do, whether Viewer, User, or Admin. The permissions in play are `skills.list`, `files.list`, `messageBatches.list`, and `models.list`. Should the script also retrieve one model at `GET /v1/models/{model_id}`, it needs `models.get`, which those roles have too.